A long migration is running in Claude Code on Lucía's desktop computer, and she has to leave for her daughter's football match. She wants to keep steering that same session from the stands.

Claude Code's `/remote-control` command lets her control a local session from her phone or the web. Before leaving, she types it inside the session on her desktop:

```
/remote-control
```

Lucía steps away from her desk often, so she can also open `/config` and turn on "Enable Remote Control for all sessions".

Remote control is off by default and may be disabled by an organization's policy. A "not available" response likely means that her administrator has not enabled it for the workspace. Running `/help` shows what is actually available in her session.